To let Claude read from a connected application such as a wiki without being able to change or remove anything there, a Claude Enterprise Owner or Primary Owner blocks the connector's write and delete tools. Each such tool carries its own setting, and the one that keeps the connector read-only is Blocked. The two other available values are Always allow and Needs approval.